**Q: How do I keep a record of every notification in Claude Code?**

Use the Notification Logging pattern from "Common Hook Patterns", the `references/patterns.md` file in the hook-development skill of Anthropic's plugin-dev plugin. The pattern logs all notifications for audit or analysis. It registers a command-type hook, one that runs a shell command, on the `Notification` event with matcher `"*"`, and the command is `bash ${CLAUDE_PLUGIN_ROOT}/scripts/log-notification.sh`. Two uses are listed for it: tracking user notifications and integrating with external logging systems. The pattern names the script but does not show its contents.

```json
{
  "Notification": [
    {
      "matcher": "*",
      "hooks": [
        {
          "type": "command",
          "command": "bash ${CLAUDE_PLUGIN_ROOT}/scripts/log-notification.sh"
        }
      ]
    }
  ]
}
```